**Is a new MCP tunnel access token limited to one tunnel?**

An access token for MCP tunnels may or may not be restricted to a single tunnel, and the Claude Compliance API shows which applies in the entry that records the token's creation. If the token is restricted, `tunnel_id` names that tunnel; if it isn't, the field is left out. The entry also has `token_id` and can have `token_name`. In `GET /v1/compliance/activities`, its type is `tunnel_token_minted`.